# Five anti-patterns in self-hosted Managed Agents operations

These mistakes apply to Claude Managed Agents (beta) with a `self_hosted` environment, where a Python, TypeScript or Go `EnvironmentWorker` on your infrastructure runs tools and mounts memory stores under `/mnt/memory`.

**Co-locating the monitor with the worker.** The two work-queue operations, `stats` for the environment's queue and `stop` for a single work item, are control-plane calls that use `x-api-key`. Whether they are made by SDK, REST or the `ant` CLI, they should run somewhere else. Setting `ANTHROPIC_API_KEY` beside the worker exposes an organization-wide credential to the agent's tool calls.

**Alerting only on session error events.** A failed mount or a failed background sync is written to the worker log and never reaches the session. When a mount fails at claim time, the outward sign is a session that is `idle` with stop reason `requires_action` and no error event. Ship the worker logs and alert on them.

**Interrupting before repairing.** `user.interrupt` re-queues a stalled session's work so that the next claim retries the mount. It belongs after the host fix.

**Killing containers outright.** A killed worker can leave its memory directory behind, and a later claim then logs `something already exists at the memory store's path`. Clearing it means deleting the directory and its unsynced edits. Stop containers with a signal that the entrypoint turns into cancellation.

**Forgetting who owns `/mnt/memory`.** A worker user that can't create directories there logs `cannot create the memory store's folder` and `the worker host must make this mount path writable`. One command resolves it:

```bash
mkdir -p /mnt/memory && chown <worker-user> /mnt/memory
```